# How to Produce and Read a Claude Code Productivity Report

The anthropics/claude-code-monitoring-guide repository on GitHub pairs an example report with a prompt for creating one. These steps use both files.

**1. Study the example.** Open `sample-report-output.md`. Claude Code produced this "Claude Code Productivity Report" using telemetry metrics and the Linear MCP integration, its connection to a team's Linear issues. Treat every figure and ticket in it as sample data.

**2. Start from the template.** To generate a report of your own, use the prompt template in `report-generation-prompt.md`.

**3. Learn the Linear metrics.** The example's "Linear Integration Metrics" part lists five measures under issue completion:

- Issues completed (9 in the sample)
- Issues created (15, made up of 6 development tickets and 9 onboarding tickets)
- Development issues in progress (6, KAS-10 through KAS-15)
- Completion ratio (60%)
- Average issue age (1 day)

Active development tickets are then grouped by priority. The "High Priority Issues" group holds five tickets marked Urgent or High, such as "KAS-10: Fix authentication timeout bug (Urgent)". The "Lower Priority" group holds "KAS-13: Update user onboarding flow (Low)".

**4. Learn the cost lines.** The "Cost Analysis" part splits spending by token direction and attaches a dollar amount to each. The example lists 3,245,670 total input tokens at $32.46 and 2,156,780 total output tokens at $70.99. Two summary lines come next: total cost, shown as $103.45, and cost per issue, shown as $2.46.